`/litigation-legal:demand-draft [slug]` is the second step of the demand-letter workflow in the litigation-legal plugin of Anthropic's claude-for-legal repository, coming after the intake command. Its argument is the slug, the name of the letter's folder under `demand-letters/`.

```
/litigation-legal:demand-draft [slug]
```

The command does four things: it runs an FRE 408 / privilege / waiver checklist, drafts the letter as a `.docx` file, writes `checklist.md` (the post-send checklist) and offers to create a matter.